**Q: I figured old sessions in the Redis store example for the Python Claude Agent SDK would clean themselves up eventually. My key count keeps climbing. What gives?**

The reference `RedisSessionStore`, a `SessionStore` adapter that holds session transcripts in Redis, never expires keys by itself. To age transcripts out, set up Redis key expiration, or run a scheduled sweep over the prefix you gave the store.

The adapter does implement `delete()`, and that method cascades: it also removes the session's subpath lists (subagent transcripts) and its index entries. It runs only when you call `delete_session_via_store()` from the SDK. Don't lean on Redis eviction as a cleanup mechanism, because eviction silently drops session data. Set `maxmemory-policy noeviction` or use a dedicated DB.